**I got Claude to write a really good first-week plan for a new hire. How do I keep that for next time without retyping everything?**

Save it as a skill, which in Claude is a stored set of instructions for one task. Claude Academy's HR tutorial does this from inside the chat where the plan was drafted. Send a message that starts along the lines of "Turn this request into a skill called first-week-plan," then describe what the skill should ask for, which files it should use, and what it should produce. Save the skill once Claude finishes. If skills are turned off for you, hold on to your original request and reuse that message for the next hire.